**Can I drop the `_20260401` from `agent_toolset_20260401` and think of it as "whatever is latest"? It looks like noise in my Claude Managed Agents config.**

Keep it. The toolset entry's required `type` value is `"agent_toolset_20260401"`, and the suffix is its version identifier. The prebuilt toolset in Claude Managed Agents is a versioned, static resource: when the underlying tools change, a new toolset version is created.

A given version therefore always delivers a known set of tools. This one provides `bash`, `read`, `write`, `edit`, `glob`, `grep`, `web_fetch` and `web_search`. An agent configured with `agent_toolset_20260401` gets exactly that version, and later tool changes ship as a different version rather than altering this one.